A Model Context Protocol (MCP) server can be told which directories or files to work on through a protocol feature that is only advisory, since nothing obliges the server to follow it. Few clients supported the mechanism, few servers depended on it, and other ways of passing the same context were available. The feature is called Roots, and that mix of loose semantics, low adoption and overlap led SEP-2577 (created 2026-04-14) to deprecate it.